**Asking for access to each project, one by one**

Amara leads application security at an online retailer. Her analysts keep messaging project owners to be let into Claude Security projects, and nobody can find last year's archived work for reference. The Claude Security setting "View all projects" addresses this: it controls whether members may open every project in their workspace, including archived projects and projects that were not shared with them. Its reach is the member's workspace.

To learn whether the organization has turned this setting on or off, Amara can query the Claude Compliance API with `GET /v1/compliance/activities`. Changes appear in the `updates` array of a `ClaudeOrganizationSettingsUpdated` activity:

```json
{
  "type": "claude_security_view_all_projects_enabled",
  "previous_value": false,
  "current_value": true
}
```

`previous_value` and `current_value` are each an optional boolean or null.